Learner drivers use a study app that answers road-rule questions through the Claude API. Its developer spent a week polishing a system prompt, the builder's standing instructions to Claude, that forbids every other topic. The app itself is an open chat box that passes along any message and displays any reply. She now wonders whether the offering counts as non-promptable.

It doesn't yet have what that status needs. A non-promptable offering on Claude Platform must have limits that the product enforces. Her system prompt helps and is worth keeping, but a prompt alone isn't enough. The app also has to restrict what end customers (here, the learners) can send, what they can see, or both. She could narrow the input side, narrow the output side by showing only answers drawn from and checked against her own road-rule content, or do both.